The Mapbox connector for Claude works from a description. A user says what map, dashboard or location app they want, and, according to the connector's Claude marketplace listing, Claude builds it with live Mapbox data. The listing gives a range of tasks: finding addresses, planning driving routes, calculating travel times, and calculating reachability areas for a given travel time.